**Shaping a vault listing in the Claude API**

Three things about a vault listing can be adjusted in the URL: whether archived vaults are shown, how many vaults fit on one page, and which page is fetched. The matching query parameters are `include_archived`, `limit` and `page`, in that order. None is required, so a caller adds only the ones it needs. They belong to the Claude API's beta List Vaults endpoint, which is reached with `GET /v1/vaults`.

```
GET /v1/vaults?limit=10&page=page_MjAyNS0wNS0xNFQwMDowMDowMFo=
```